A paying Claude customer who is locked out may need to find their login information, cancel the subscription, or learn whether they qualify for a refund. Anthropic's team can handle each of these requests, provided it is able to validate details of the account and of the payment method that was used. This service is called subscription support, and it is requested by selecting "I can't login" in a Help Center conversation.